# Briefing: Claude via AWS AI Factories

**Announcement.** On Dec 2, 2026, Anthropic published a changelog entry titled "Claude via AWS AI Factories is now available." The offering lets enterprises in approved geographies run Claude in their own data center, so inputs and outputs stay on premises.

**The deployment.** Claude runs on a dedicated deployment inside the customer's facility. AWS builds that deployment and also operates it. The enterprise supplies three things: the data center space, the power, and the cooling.

**How Claude is served.** Inside the AWS AI Factory, Claude is served through Amazon Bedrock. Inference, the step in which the model takes an input and produces an output, runs entirely on AI infrastructure located in the customer's own data center.

**Why the data stays on site.** Anthropic ties the on-premises result to the location of inference. Because that work is carried out entirely in the customer's data center, the inputs sent to Claude and the outputs that Claude returns remain on premises.

**Limit on availability.** The Dec 2, 2026 announcement is addressed to enterprises and applies only in approved geographies. It is not a statement that every enterprise in every location can set up this deployment.